A nurse manager leaves his laptop open and plugged in overnight so that Claude's 6 AM briefing will be ready when he wakes up. He worries that closing the lid would cancel it.

In most cases the laptop can sleep. Scheduled tasks in Claude Cowork, available on all paid plans, run remotely, so they keep to their cadence even when the computer is asleep or the Claude Desktop app is closed. They work with his connectors and the files saved to his Claude account.

There is one exception to check. If he picked a folder for Claude to work in when setting up the task, **Require this computer** turned on, and the task runs only while the computer is awake and Claude Desktop is open. A briefing built from connectors, with no folder chosen, avoids that limit.